A contractor inherits an older webinar site whose code draws presenters' screens onto an HTML canvas. Before changing anything, he wants to understand the pattern that the previous team followed.

It is the canvas-based way of receiving a screen share in the Zoom Video SDK for Web, which the guide in the partner-built Zoom plugin (Anthropic's knowledge-work-plugins repository) labels legacy. The app supplies its own canvas and listens for `active-share-change`, the event fired when someone starts or stops sharing. On `'Active'` it calls `startShareView` with the canvas and the sharer's ID. On `'Inactive'` it calls `stopShareView` with no arguments.

```javascript
const receiveCanvas = document.getElementById('share-view-canvas');

client.on('active-share-change', async (payload) => {
  const { state, userId } = payload;
  if (state === 'Active') {
    await stream.startShareView(receiveCanvas, userId);
  } else if (state === 'Inactive') {
    await stream.stopShareView();
  }
});
```

The guide recommends `attachShareView` instead for SDK 2.2.10 and later.